**Q: A consultant's first two questions about our preserved-thinking migration were "which cloud, which model?" Why does that come first?**

Those answers shape everything after them. The model matters because the check, which matches replayed `thinking` blocks against their original system prompt, tools and messages, applies only to models with preserved thinking: Claude Fable 5.2 and 5.1, Claude Mythos 5.2 and 5.1, Opus 5.5+, Sonnet 5.5+ and Claude Haiku 5.5.

The platform may be the Claude API, Claude Platform on AWS, Amazon Bedrock, Google Cloud Vertex AI or Microsoft Foundry. Platforms that offer the related betas use the same names but accept them in different ways. Confirm availability and the passing method in your platform's own documentation instead of assuming.